**Q: Was Claude Enterprise TRY's first contact with AI tools?**

It was not. Kaare Øystein Trædal, CCO at TRY, said the Norwegian communications group had been trying AI tools before it chose Claude Enterprise. In Anthropic's case study on TRY he put it this way: “We were already experimenting with AI tools across the organization, but recognized the need for a more structured, enterprise-wide approach.” By his account, then, what TRY lacked was structure and company-wide coverage, since experimentation was already happening across the organization. TRY went on to evaluate several AI solutions and selected Claude Enterprise.